A blockchain address can be added to the TRES Finance address book before it has appeared in any transaction known to TRES. The `tres-import-contacts` skill, part of the TRES Finance plugin for Claude Code, says the entry gets created either way. This holds for both mutations the skill uses, `setCustomAccountName` for the name and `setCustomAccountNameLabelTags` for the tags. The name call needs only these variables:

```json
{
  "identifier": "<the address>",
  "labelValue": "<the contact name>"
}
```